**`usage_report/messages` and `cost_report` are closed to Claude Enterprise**

`/v1/organizations/usage_report/messages` and `/v1/organizations/cost_report`, the endpoints of the legacy Usage and Cost API, are unavailable to Claude Enterprise organizations. An integration that called them moves to the beta Usage and Cost Analytics API, and its usage totals may rise as a result. The legacy usage report skipped some Claude products, for example Cowork, text chats in Claude, and Claude Code in the terminal. The Analytics API counts that usage.